A computer science student edits his Claude Code settings while a session is open. He has three doubts: whether he must quit and relaunch, whether he typed his permission rule correctly, and whether a misspelled model name would be caught.

A separate Claude Code release addressed each doubt. Since 1.0.90, settings file changes take effect immediately, with no restart required, so he can save the file and keep working. To check the rule, he runs `/doctor`, which 1.0.97 taught to validate permission rule syntax and suggest corrections. For the model name, 1.0.111 made `/model` validate the model names provided to it.

```
/doctor
/model
```